**I want to match workspace rate limit entries up with the organization-level ones. Which field do I join on?**

Join on `rate_limit_id`. Each WorkspaceRateLimit entry returned by the Claude API's List Workspace Rate Limits endpoint (`GET /v1/organizations/workspaces/{workspace_id}/rate_limits`) carries a `rate_limit_id` string, which is the `id` of the organization's RateLimit entry that the workspace entry applies to. The same entry also has a `workspace_id` string, the ID of the Workspace it applies to. If you gather results from several workspaces into one table, `workspace_id` tells you which workspace a row belongs to, and `rate_limit_id` links that row to its organization-level entry.